**How Notion organizes Claude agents for a whole team**

Notion product manager Eric Liu told Anthropic that agents currently feel one-to-one: "It's you and an agent in an interface." He argues that deploying them at scale is really a collaboration problem, since a full team has approval processes to satisfy. The practices below are those he described for External Agents, Notion's feature built on Claude Managed Agents.

1. **Reuse patterns from human collaboration.** Liu said suggested edits, version history and shared knowledge bases turn out to be critical when agents and humans work together.

2. **Let a shared board orchestrate.** On Notion's task board, moving a task to "ready to start" invokes a Claude session. Claude draws context from connected pages, the design system, API docs and product requirements documents.

3. **Route parallel work to approvers.** Customers can launch 30 or 40 jobs at once, according to Liu, and Notion's platform sends them to the right person for approvals.

4. **Give each stage its own agent.** Notion created one Claude agent that investigates, one that plans and one that builds. Each can have its own permissions, contexts and automations.

5. **Vary who manages what.** In Liu's example, a few people manage the review agent, while many people can manage the investigator agent.

6. **Start work from triggers.** Three weeks after launch, Liu reported that 90% of turns with Claude agents in Notion were automations, set off by a Notion page, a Slack message or a scheduled run rather than by direct chat. The top workspaces had three or four agents running dozens of threads per day in multiplayer workflows, mostly through those automations.